A self-taught automation builder has several separate Claude tasks that each work well, but she copies results from one into the next by hand. She is curious what someone further along was trying next.

Jared Sires, Anthropic's go-to-market product manager, was moving in that direction as of Anthropic's June 5, 2026 article about his work. He had already built the CLAFTS email-drafting tool with Claude Code, plus daily brief and daily recap skills for his calendar. His work was pushing further into agent territory: he was experimenting with the Agent SDK and with chaining workflows, meaning the output of one Claude run feeds the input of the next. The article presents this as experimentation in progress at that date and reports no results from it.